# Design note: who is responsible for what under MCP SEP-2243

SEP-2243 is the Model Context Protocol (MCP) proposal, created on 2026-02-04 and now Final, that mirrors JSON-RPC fields into HTTP headers on the Streamable HTTP transport. With the same information in two places, a gateway might route on the headers while the server executes from the body. The design divides the work of keeping the two aligned.

**Server SDKs** supply the way to declare a mirrored tool parameter: some mechanism, for example an attribute or a decorator, that marks it with `x-mcp-header`.

**Client SDKs** implement the client behavior of extracting those values from the request and encoding them as header values.

**Both sides** must validate that headers and body are consistent. Validation is listed as a shared implementation requirement.

**Intermediaries**, meaning proxies, load balancers and similar network components, have permission but no duty in two kinds of failure: a malformed Base64 header value, and a header missing while the body has the value. They MAY reject such a request with a 400 status code. For the server, rejection is mandatory and consists of HTTP 400 together with a JSON-RPC error code, `HeaderMismatch`.

## What changed after finalization

The number for `HeaderMismatch` moved. SEP-2243 originally assigned `-32001`, and the error-code allocation update in PR #2907 reassigned it to `-32020`. An implementer working against the current specification should read each `-32001` in the SEP as `-32020`.

The old number is still in the SEP's tables because the proposal is preserved as a historical record of the design that was accepted. The authoritative, up-to-date requirements are in the current specification at https://modelcontextprotocol.io/specification.